**Q: `ExitWorktree` ran with `discard_changes`, but the git worktree is still there. Bug? I expected it to be removed no matter what.**

This is intended if something else is still working in that worktree. Claude Code 2.1.359 (January 5, 2027) changed `ExitWorktree` to keep a worktree that a subagent or an agent team teammate is still using. The worktree is kept even with `discard_changes`, so that option does not override the check.

When a worktree survives `ExitWorktree` on 2.1.359 or later, look for a subagent or a teammate from an agent team that is still using it. Either one is enough for Claude Code to leave the worktree in place.